A website operations manager faces the same change to a page element across a huge number of pages. Her estimate runs to weeks of staff time, and she wants a reference point for what AI agents have done with comparable work.

Anthropic's case study on Gradial, an enterprise marketing execution platform using Claude Opus 4.7, reports that bulk component update operations that used to take 300+ hours can now be done in less than 10 hours, with perfect accuracy. The case study ties this to first-pass accuracy, meaning output that is right on the first attempt. CEO Doug Tallmadge said: "Improvements in first-pass accuracy on content operations tasks can automate work that would otherwise require hundreds of hours of effort and QA." He said the time savings let teams deliver more contextual, personalized experiences.